**Q: I already have expected loss covered and mainly need credit VaR and counterparty exposure work. I assume the pyvar-credit-risk skill stops at basic PD/LGD/EAD?**

It goes further than that. The `pyvar-credit-risk` skill, part of the Pyvar Credit Risk plugin in the Claude plugin marketplace, does cover expected loss and PD/LGD/EAD (probability of default, loss given default and exposure at default). Its listing also names credit VaR (value at risk) by both the Vasicek and Monte Carlo approaches, IRB and standardised capital, SA-CCR, XVA in the form of CVA, DVA and FVA, and CDS (credit default swap) pricing. These areas are among pyvar's 55 credit-risk functions, which the skill runs on the live pyvar.com API.